# How far each Claude model reaches for background compaction

Background compaction is a beta Messages API feature that summarizes a conversation in a separate request while new turns keep flowing. Seven platforms offer it: the Claude API, Amazon Bedrock, Amazon Bedrock (bedrock-runtime), Claude Platform on AWS, Claude Models on Google Cloud (Google managed), Microsoft Foundry (hosted on Anthropic) and Microsoft Foundry (hosted on Azure). Models can be ranked by how many of the seven list them.

**All seven.** Claude Opus 5.5, Opus 5, Opus 4.8, Sonnet 5.5, Sonnet 5 and Haiku 5.5 appear everywhere. An application that must keep one model across all platforms picks from this group. No Haiku model other than Haiku 5.5 is listed at all.

**Six, with a gap on Azure.** Claude Fable 5.1, Fable 5 and Opus 4.7 are absent only from Microsoft Foundry (hosted on Azure).

**Six, with a gap on Bedrock.** Claude Sonnet 5.6 has the same reach but a different hole. Both Foundry hostings, Google Cloud, Claude Platform on AWS, bedrock-runtime and the Claude API carry it, while Amazon Bedrock does not.

**Five.** Claude Fable 5.2, Opus 5.6, Opus 4.6 and Sonnet 4.6 have both gaps: neither Amazon Bedrock nor Azure-hosted Foundry lists them. The other five platforms do.

**One.** Claude Mythos Preview has background compaction on the Claude API and nowhere else. It is also the sole difference between the Claude API's list and the list shared by Google Cloud (Google managed) and Microsoft Foundry (hosted on Anthropic).

The three remaining models, Claude Mythos 5.2, Mythos 5.1 and Mythos 5, fall between these last two groups or alongside the group of five.